New regulatory releases can be mapped onto an investment firm's compliance calendar and onto the policies they touch, and outbound decks and letters can get an initial check against the SEC Marketing Rule. Both jobs are done by Claude in the compliance workflow of Anthropic's guide "The AI investment firm", where the marketing check is described as a first pass.